`@beta_tool(eager_input_streaming=True)`

The `@beta_tool` decorator declares a Python function as a tool for the beta tool runner, `client.beta.messages.tool_runner(...)`, which is the Claude API Python SDK helper that drives the tool-calling loop. With the argument `eager_input_streaming=True`, the input that Claude writes for that tool streams as it is generated. Tools used with a streaming runner, one created with `stream=True`, should be declared this way.

```python
@beta_tool(eager_input_streaming=True)
def write_file(path: str, contents: str):
    """Write text to a file at the given path"""
    ...
```